An escape-room company is about to let its Claude Fable 5 coding agent keep notes across runs, and the developer wants house rules written before the first note exists. What belongs in a note, and what happens when one goes stale?

The suggested memory prompt settles both questions:

```text
Store one lesson per file with a one-line summary at the top. Record corrections and confirmed approaches alike, including why they mattered. Don't save what the repo or chat history already records; update an existing note rather than creating a duplicate; delete notes that turn out to be wrong.
```

In practice, a lesson about the door-lock controller's reset order gets its own file, headed by a single summary line. An approach that worked is recorded just as a correction is, with the reason it mattered. The folder layout is skipped because the repo already shows it. New findings about the controller update the existing file, and a disproved note is deleted.